Finding the most expensive claude.ai projects, pulling figures for just one project or one code, and feeding per-project usage and cost into internal systems all point to the same tool. So does chargeback, where project work is billed to a cost center, a client-matter number, or some other code. For a Claude Enterprise organization, that tool is the Usage and Cost Analytics API with a report by project and project tag, a beta feature in which a tag is the label an organization sets on a project.